The trailing 12 months is the default window for "recent activity" when a household's first alternative-investments brief is prepared in Anthropic's Claude for Financial Advisors plugin; later briefs default to the period since the last one. An advisor can supply an as-of/cutoff date to anchor that portion instead, and can name a fund or manager to narrow the focus. Neither is mandatory. To run, the alts-brief skill requires only the name of the client or household.